**Decision guide: does the Claude Cookbook orchestrator-workers recipe fit your job?**

In this Python recipe, a `FlexibleOrchestrator` object sends the task to an orchestrator LLM call that decides on subtasks at runtime, then passes each subtask to a worker LLM call. The questions below test the fit.

**Do the right subtasks change with the input?** If so, the pattern applies. The recipe's demonstration writes several styles of marketing copy, chosen because products differ in which angle serves them, and features and audience determine the strongest variations. An orchestrator adapts to that where a fixed template repeats itself. The recorded water-bottle run shows the effect: the planning prompt lists `formal` and `conversational` merely to illustrate the format, and the orchestrator returned `technical-specifications`, `lifestyle-emotional` and `benefit-practical`. When subtasks are predictable, simpler parallelization is the better choice.

**Is latency critical?** Then avoid this pattern, since multiple LLM calls add overhead. The recipe's `process()` method also runs its workers sequentially:

```python
for i, task_info in enumerate(tasks, 1):
    print(f"[{i}/{len(tasks)}] Processing: {task_info['type']}...")
```

**Should the planner and the workers use different models?** As written they cannot. Every call passes `model=self.model`, one setting that defaults to `claude-sonnet-5-5`, so separate models require changing the class.

**Do you want versions to compare, or one merged answer?** The recipe delivers versions. `process()` prints each output and returns `{"analysis": analysis, "worker_results": worker_results}`, in which each result holds `type`, `description` and `result`. That suits comparing strategies or styles side by side. No final LLM call synthesizes the outputs, so a single combined text needs a step you add yourself. For a simple, single-output task, the pattern is unnecessary complexity.